Customer-managed encryption keys (CMEK) for Claude Enterprise are set up in three ordered steps. The organization first asks its Anthropic account team for access. Anthropic then enables CMEK. After that, the organization's Owner or Primary Owner connects a key. CMEK lets an eligible organization encrypt certain new Claude data at rest with a key from its own cloud account, and the Owner and Primary Owner are the two roles named for making the connection.